A café owner who codes on weekends wants to call his ordering plugin `Café_Orders`. Before submitting it to the Claude plugin directory, he checks what the `name` field in `plugin.json`, the plugin's manifest, should look like.

The directory asks for lowercase letters, digits, and hyphens, up to 64 characters, starting and ending with a letter or digit. His choice breaks the pattern in several ways, with different results. The `é` is a non-ASCII character, which blocks submission with the finding **Non-ASCII identifier**. Any other break, such as the uppercase letters or the underscore, draws only a warning, and he could submit without fixing it.

He follows the pattern fully, using his shop's name:

```json
{
  "name": "belvedere-cafe-orders"
}
```